MLR 2 (Collect and Display) goes in the Explore phase, MLR 7 (Compare and Connect) in the Discuss phase, and MLR 8 (Discussion Supports) wherever discussion needs support. These are fallback choices for an Illustrative Mathematics (IM) lesson, used in the absence of recommendations from the Learning Commons Knowledge Graph. Such a lesson also draws on Think-Pair-Share, Stronger and Clearer Each Time and Compare and Connect for discourse, names 2–3 SMPs verbatim in the plan's Section 1, and reads as teacher-friendly rather than academic. Anthropic's `k12-lesson-plan-creation` skill gives Claude these instructions for math lessons it treats as IM-confirmed.